`rfq-to-quote` is Chain 1 of the Claude for Manufacturing plugin, a twelve-step chain that links three member skills and one step of its own:

`customer-inquiry-intake` → `data-consolidate` → design step → `quote-build`

Steps 1 to 5 run through `customer-inquiry-intake`. Step 6 is `data-consolidate`, including its backflush check. The design step, step 7, is run by `rfq-to-quote` itself. Steps 9 to 11 are `quote-build`, used with its reference file `../quote-build/reference/hours-ladder.md`, and they end in that skill's two delimited documents.